At month end, a bookkeeper for a design studio is reconciling purchases that an automated agent made. An outside provider says one payment went through. He needs to know whether the record in front of him repeats the provider's word or reflects something that was observed separately.

OnChainDiligence, an evidence and reconciliation tool for autonomous-agent payments, addresses this distinction. Its Claude marketplace listing states: "Provider claims and independently observed evidence remain explicitly separated." A provider claim is what an external provider says happened. Independently observed evidence is what was observed apart from that claim.

Because OnChainDiligence, by its listing's account, keeps the two apart, the bookkeeper can read the provider's statement as a statement and look to the independent evidence to see what it supports, without one being passed off as the other.